A freelance developer named Hana has agreed to connect a client's booking system to Claude. She is stuck at the first step: she cannot tell whether the server should run remotely or on each user's computer, nor how to shape the actions it exposes.

Those early decisions are the job of `build-mcp-server`, the entry point of Anthropic's `mcp-server-dev` plugin for building MCP servers. The skill does four things. It interrogates the use case. It picks a deployment model from three options: remote HTTP, MCPB (a local stdio server packaged with its runtime) or local stdio. It picks a tool-design pattern. Finally, it routes to a specialized skill, either `build-mcp-app` or `build-mcpb`, where the chosen path needs one. Hana can start it directly:

```
/mcp-server-dev:build-mcp-server
```